Schema design, auth, file storage and scheduled jobs are among the tasks that one Claude Code plugin lists as its scope. Its marketplace entry also names backend development, real-time features and AI agents. The plugin making that claim on claude.com is the Convex plugin, the official plugin for Claude Code made by Convex.